The inbox-manager skill in Anthropic's Small Business plugin separates bills from receipts by whether money has moved. A bill asks for money that has not moved yet and carries an invoice number, a due date, an amount owed, or payment instructions. A receipt confirms money that already moved. Bills go to the `ap-processor` skill, while receipts are generally handled and filed (a receipt over the owner's threshold is also handed to `ap-processor`). The skill warns that getting this backwards leaves a bill in the archive until it goes past due.